An operations analyst at an insurance brokerage has been handed a list of scripting chores against Form.io. Some touch the whole platform, some a single project, and one involves PDFs. He would like one reference that spans all of them while he works with Claude.

The formio-api skill in the Form.io plugin for Claude is a comprehensive Form.io API reference. It covers every endpoint in the Form.io API Postman collection, across four scopes: platform admin, project admin, runtime/end-user and PDF. His chores map onto those scopes: platform-wide work falls under platform admin, single-project work under project admin, and the document task under PDF. The skill ships as part of the plugin, which he can add from its marketplace listing with "Add to Claude."